# How to Move from Assessment to Letter in Prior-Auth Subskill 2

These steps are for a payer reviewer running the Decision & Notification subskill (Subskill 2) of the Prior Authorization Review Skill, a Claude Code skill in Anthropic's anthropics/healthcare repository.

**Finish Subskill 1 first.** Subskill 2 reads the consolidated assessment that Subskill 1 produces and requires no tools, since it only generates documents:

```python
import json
from datetime import datetime, timedelta

with open('waypoints/assessment.json', 'r') as f:
    assessment = json.load(f)
```

The instructions have Claude verify three things: the file is present, it includes a recommendation field, and clinical data is available. When one is missing, the message is "Assessment not found - Please complete Subskill 1 first." and the subskill exits.

**Put custom templates in place.** Before generating letters, Claude is told to look in `prior-auth-review-skill/assets/` for a template matching the decision type and to use it as the base. Without one, it is to generate a nicely formatted PDF from the placeholders defined in `notification-letter-templates.md`.

**Read the assessment summary.** It lists the recommendation (APPROVE, DENY or PEND), the confidence percentage, the policy ID and title, the number of criteria met, the number of documentation gaps and the rationale.

**Answer the prompt.** The question is "Accept this recommendation as the final decision? (Yes/No/Override)". Choose Yes to proceed with the recommendation, No to exit to the menu, or Override to change it.

**If you override, give a reason.** You select APPROVE, DENY or PEND and explain why. The change is documented in an `override_info` record with `override_applied`, `original_recommendation`, `final_decision`, `override_reason` and `override_date`, the last set with `datetime.now().isoformat()`.